**I'd like to hand Claude real work at my company, but I'm nervous about mistakes slipping by. How did owners at Anthropic's workshops deal with that?**

Many of them shared the worry. Lina Ochman, Anthropic's Head of U.S. SMB, wrote on September 10, 2026 that her second lesson from the Claude SMB Tour workshops was that owners use AI for important work but worry about accuracy. What resonated most with them was treating Claude like a new employee at first: building trust in its abilities over time, then delegating more as it gains context on daily workflows and organizational needs. One example is Rick Smith, owner of Broadcast Blinds, who prompts Claude to flag when it is assuming versus knowing.